`CLAUDE_CODE_ENABLE_TELEMETRY` belongs to a group of Claude Code variables that must be set in the shell, user settings, or managed settings. The group also covers the OpenTelemetry variables that turn on export, choose its destination, or capture content. Claude Code ignores these in project and local settings, apart from off values. Other telemetry variables aren't restricted this way: `OTEL_RESOURCE_ATTRIBUTES` and the export interval, timeout, and compression variables, such as `OTEL_METRIC_EXPORT_INTERVAL`, still apply from project and local settings.